**The with-and-without comparison for plugin output**

Comparing output with and without the plugin is a test to run before submitting a plugin to the Claude plugin directory. The method is to run the plugin's skills on real prompts, then compare the output with what Claude produces for those prompts without the plugin. The comparison covers something that the directory's automated validation and scan don't, since those check how a plugin is built and not whether it helps the people who install it.